**Q: Windows fleet, Claude Desktop on 3P. Deleted app data and `~/Claude/`. Anything else Windows-specific?**

Yes, two more locations, if they exist on the machine. A full reset of Claude Desktop on third-party (3P) on Windows also deletes `%APPDATA%\Claude-3p\`. Then look in `%LOCALAPPDATA%` for any folder whose name is `Claude-3p.` followed by a date, and delete each one you find. Claude Setup used those dated folders to keep the user's earlier data, so leaving them behind leaves that older data on the device. Not every device has these folders. Memory dumps that Windows made are also left behind by a reset and have to be removed separately.